**Pairing session: a first Docker Compose restore of self-hosted Claude Managed Agents**

Ines watched over Daniel's shoulder as he opened three terminal tabs to restore a backup.

"Close two of them," she said. "Every `docker compose` command in the restore comes from one terminal, and we set that terminal up first."

Daniel asked what the setup was. She had him type:

```bash
unset ANTHROPIC_BASE_URL ANTHROPIC_API_KEY ANTHROPIC_AUTH_TOKEN
```

"If those hold values, Compose hands them to our server, and the server makes its model calls with them."

Their stack used an extra egress file, so Daniel began to export only that file. Ines stopped him: `COMPOSE_FILE` has to list every file, which includes `docker-compose.yml` and a `docker-compose.override.yml` if there is one. They had no override file, so the line became:

```bash
export COMPOSE_FILE=docker-compose.yml:docker-compose.egress.yml
```

"Do we need `COMPOSE_PROJECT_NAME`?" he asked. Only a stack with a custom project name exports it, she said, and theirs had none.

Next came `unset CMA_SANDBOX_WORKSPACE_KEEP`. They had already turned off idle cleanup, and a value left in the terminal can turn it on again.

Daniel reached for `docker compose down` and paused over which directory to use. "The one where the stack was last started," Ines said. "For us that's the new release's directory. After a failed redeploy it would be the old one."

With the stack down, he changed to the old Compose directory, where the remainder of the restore takes place, and brought up the database by itself:

```bash
docker compose up -d --wait postgres
```